A developer drafting a tax-related skill knows it handles only one country's rules. He hesitates to write that down, because he has read that the plugin must not favour one option over another. In Anthropic's small-business plugin for Claude, the connector neutrality rule (`shared/connector-neutrality.md`) answers him directly. Neutrality concerns vendors: connectors in the same category, such as two ledgers or two CRMs, are peers and are never ranked. The rule lists honesty about scope among the things it does not change. A skill built for one country's tax regime says so, as set out in `shared/currency-and-locale.md`. The rule treats that line as a scope statement, not a vendor ranking. So the developer should state the limit plainly in his skill, since it describes what the skill covers and compares no products.